When users in some organization of a Claude for Government tenant can't use Claude, a tenant administrator needs to know what stands in the way and where to fix it. The same question comes up while a new deployment is being set up. The tenant admin portal answers it in one place, which lists the blocking items across the tenant's organizations along with where each is resolved: the **Readiness** page.